Three short tests cover a Zoom Video SDK integration on Linux before deep debugging begins. One end-to-end run should issue a token and join successfully. Publishing and subscribing to audio and video should finish with the callbacks the app expects. Leaving and then rejoining should leak no listener or stream state. The Video SDK Linux preflight runbook, a file in the partner-built Zoom plugin of Anthropic's knowledge-work-plugins GitHub repository, calls these tests its quick probes.